The office manager of a veterinary group has been emailing a plugin zip to each clinic. She would like one central copy, but she hesitates to upload it because she thinks it might land in a public catalog.

As an Owner of a Claude Team or Enterprise organization, she can add it in **Organization settings**, with **Add** on the **Plugins & skills** page or **Add plugins** on the **Plugins** page. A plugin or skill added there is private to the organization, and adding it doesn't publish it anywhere. It appears on the **Inventory** tab or the **Plugins** page. She then sets its availability for members in claude.ai and Cowork by opening the menu at the end of its row, selecting **Default access**, and choosing a value such as **Available to install** or **Installed by default**.